A 3,000-token prompt is too short to cache on Claude Haiku 4.5, Opus 4.5 or Opus 4.6, which require 4,096 tokens. The same prompt qualifies on Claude Opus 4.7 and Mythos Preview, whose threshold is 2,048 tokens, and on Claude Sonnet 4.6, Sonnet 5, Opus 4.1 and Opus 4.8, whose threshold is 1,024. Each figure applies where the model is offered on the Claude API, Claude Platform on AWS, Claude in Microsoft Foundry or Claude Models on Google Cloud (Google managed), and is that model's minimum cacheable prompt length for prompt caching.